A weather chatbot for sailors takes the first content block of every Messages API response and shows it as the answer. Since its move to Claude Haiku 5.5, the bot sometimes finds no answer there, even though its requests never mention `thinking`.

Adaptive thinking is on by default in Claude Haiku 5.5, so a response can open with thinking blocks, the content blocks that represent the model's reasoning. Position no longer identifies the answer. The bot should go through the blocks and select them by their `type` field, which tells a `thinking` block apart from the rest.

There is a second rule for the bot's forecast lookup tool. When the code returns tool results to Claude Haiku 5.5, it must pass the `thinking` blocks back unmodified. Selecting by `type` decides what sailors see on screen, while those blocks still travel back intact with the tool results.